# Code Review: Moving a Bedrock Chat Function to Claude Sonnet 5 (Python)

The pull request switches the model from Claude Sonnet 4.5 to Claude Sonnet 5 and touches extended thinking, the feature in which Claude reasons before answering.

## Comment 1 (blocking): the manual budget is rejected

```python
additional_model_fields["thinking"] = {
    "type": "enabled",
    "budget_tokens": thinking_budget
}
```

Claude Opus 4.7 and later models, including Claude Opus 5 and Claude Sonnet 5, do not support `thinking.type: "enabled"` with `budget_tokens` and answer with a 400 error. The same configuration is deprecated on Claude Opus 4.6 and Claude Sonnet 4.6. Please switch to adaptive thinking, where Claude decides how much to reason:

```python
additional_model_fields["thinking"] = {
    "type": "adaptive",
    "display": "summarized"
}
```

The effort parameter takes over from the budget. Its level is soft guidance for Claude's thinking allocation.

## Comment 2: keep the old block for 4.5 models

Any path that still calls Claude Haiku 4.5, Claude Sonnet 4.5, Claude Opus 4.5 or an earlier model needs the `enabled` block, because those models lack adaptive thinking.

## Comment 3 (blocking): do not edit earlier reasoning

```python
# reasoning_text holds the reasoningText object of a previous reply
reasoning_text["text"] = reasoning_text["text"][:500]
```

This line shortens thinking text before it is sent back in a follow-up. In `reasoningText`, a cryptographic `signature` field accompanies `text` and verifies that the content has not been tampered with, which guards against safety issues from altered reasoning. The thinking text cannot be modified, so remove the line.